A contract-drafting tool runs on Claude Sonnet 4.6. For tricky clauses, its developer has been copying the draft into a separate request to a stronger model and pasting the answer back by hand.

The Claude API advisor tool (beta) fits this job. It is a server-side tool that lets the request's model, called the executor, consult another model, called the advisor. `claude-opus-4-8` is a valid advisor for a `claude-sonnet-4-6` executor.

Because the tool is in beta, the request has to opt in. In the Python SDK, call the beta namespace and pass the beta name:

```python
response = client.beta.messages.create(
    ...,  # model, messages, and tools including the advisor tool
    betas=["advisor-tool-2026-03-01"],
)
```

The alternative is to send the HTTP header, which suits raw requests:

```
anthropic-beta: advisor-tool-2026-03-01
```

Either route turns on the same beta.